To run a focused bar prep session of a set number of questions and have the results saved, a student using Anthropic's law-student plugin (from the claude-for-legal repository) passes the session option:

```
/law-student:bar-prep-questions --session <n>
```

Here `<n>` is the number of questions, and the results are written under `session_history` in `study-plan.yaml`. Instead of `--session <n>`, the argument can be `--mbe`, `--essay` or the name of a subject. The command calls the plugin's `bar-prep-questions` skill.